**Pushes that still need the runner host's credentials**

Some pushes from a Claude Code self-hosted runner keep depending on the host's git credentials and its route to `github.com` after you turn on the Anthropic git proxy (Anthropic-managed git). Those credentials have to live somewhere other than the global git config, since a runner using the proxy deletes and replaces that config. The pushes in question are the one the runner makes for `--push-outcome-on-release` and any that a `post-session` hook performs. Self-hosted environments are offered in public beta to Team and Enterprise plans.